New Jersey's NJMMIS Billing Supplements are selected through an ASP.NET dropdown postback that covers 28 provider types, according to the state Medicaid policy checklist in the fraud-detection skill of Anthropic's anthropics/healthcare repository. The PDFs themselves sit at `?document=<file>.pdf`, and the command-line tool curl can fetch them. The checklist adds that the state's true manuals are elsewhere: they are N.J.A.C. 10:49+, hosted on LexisNexis in HTML only.